**Keeping thinking small after leaving Claude Sonnet 5.5**

A developer who avoided up-front thinking on Claude Sonnet 5.5 with `"thinking": {"type": "between_tools"}` can still ask for less thinking on Claude Opus 5.6, though some space has to be reserved for it. The control is a lower effort level, paired with a higher output limit. An example Messages API migration takes `max_tokens` from 4096 to 16000, deletes the `thinking` field, and adds `output_config` with effort `low`:

```json
{
  "model": "claude-opus-5-6",
  "max_tokens": 16000,
  "output_config": { "effort": "low" },
  "messages": [{ "role": "user", "content": "..." }]
}
```